One user profile serves the entire application when a company sets up safeguards for a Claude-based product that outsiders use without it being a promptable offering, meaning a product where they prompt the model for open-ended responses. Such a product falls within the company's own application for Enterprise Frontier Safeguards (EFS), which is in beta.